Two different things go by the word "streaming" in the Anthropic Python SDK. Receiving Claude's output as events is one feature. Consuming the raw HTTP body yourself, with no reading until you ask for it, is another, and it's provided by `.with_streaming_response`. If deferred reading isn't needed, there is also a property that loads the complete body at request time, unless the method streams its result (for example, with `stream=True`). That property is `.with_raw_response`.